Desktop work and web work bring different things to learn when building on the beta Python or TypeScript SDK toolsets. A desktop agent deals with coordinates, with image limits (the API rejects an image over the model's limits) and with 17 tools, which together form the computer use tool. A web agent deals with member tools and a `browser_state` block, the parts of the browser use tool. Security considerations are separate for the two, so an agent using both needs attention to each set.